**Q: For a benchmark comparison I'd love to rerun our old tests on `claude-2.1` and the original Claude Sonnet 3. Still possible through the Claude API?**

No, both are gone. Claude 2.1 (`claude-2.1`), Claude 2.0 (`claude-2.0`) and Claude Sonnet 3 (`claude-3-sonnet-20240229`) were all retired on Jul 21, 2025. Claude Sonnet 3.5 can't stand in as a baseline either: both of its versions, `claude-3-5-sonnet-20240620` and `claude-3-5-sonnet-20241022`, were retired on Oct 28, 2025. These dates apply to the Claude API, Claude Platform on AWS, Claude Models on Google Cloud (Anthropic managed) and Microsoft Foundry. Amazon Bedrock and Claude Models on Google Cloud (Google managed) set their own schedules, so the dates above don't describe availability on those two platforms.